**Could we ship our Specialized Access product first and do the pen test and threat model afterward?**

The pen test cannot wait. Under the Anthropic Cyber Defender Program Requirements for the Cyber Verification Program, a Constrained Offering at the Specialized Access tier needs a penetration test before general availability, along with a written threat model. A qualified independent third party performs the test, or an internal red team independent of the team that builds the product. Anthropic provides the scope, which includes attempts to obtain unconstrained model access, and all High and Critical vulnerabilities must be remediated before general availability. The threat model identifies reasonably foreseeable misuse vectors and maps each to preventive and detective controls. Update it at least annually and before any material change, and provide it to Anthropic with each submission.